EFS workspaces, meaning workspaces on Claude Models on Google Cloud (Anthropic managed) with the beta Enterprise Frontier Safeguards turned on, must never receive protected health information (PHI). The feature isn't a HIPAA-eligible service, and your Business Associate Agreement (BAA) doesn't cover it. The separation also applies to whole organizations: one with HIPAA readiness turned on can't get EFS. Run PHI workloads in a separate organization where HIPAA readiness is on.